One candidate setup for a bedtime-story app on the Claude API came out slower than a rival in the quick screening, yet it cost less per story. The developer's finger hovers over delete.

It should stay. After the quick first pass of a model x effort x thinking sweep, only clear losers are dropped. Slowness counts when a configuration is slower than another by more than the noise (the gap between two runs of the same setup) and also has no better quality and no lower cost. The cheaper story setup doesn't meet that last condition.

The other ground for dropping is quality: a configuration goes when it is under the quality bar by more than the margin set in the decision rules written before the first comparison.